**A colleague told me that a chat app on Managed Agents can't put a person between the agent and bash, because tools run server-side. True?**

No, and one of the sample apps shows it. The assistant-ui quickstart for Claude Managed Agents (beta) is a spreadsheet analyst in which each bash command renders an Allow/Deny gate inline in the chat before the command runs. The person in the conversation gets the choice to allow or deny it there.

Your colleague is right about where execution happens: the managed session, a running agent instance, runs the agent loop server-side and executes bash inside a sandbox. The gate comes ahead of that execution. To read the implementation, open `managed-agents/assistant-ui` in the `anthropics/claude-quickstarts` GitHub repository.